Anthropic's session-report skill gives Claude five kinds of anomaly to look for when it writes findings about Claude Code usage. The first is a project or skill consuming a disproportionate share. The second is a cache-hit rate below 85%. The third is a single prompt accounting for more than 2% of total tokens. The fourth is subagent types that average more than 1M tokens per call, and the fifth is cache breaks clustering.